**Q: Custom deployment name in Claude Code. A message got flagged and the model switched on its own. Why, and how do I stop it?**

That behavior reached custom names in Claude Code 2.1.312. Claude Code makes automatic model switches after a flagged message, and that release extended them to cover model names Claude Code doesn't recognize, such as custom deployment names. A session running under your own deployment name is therefore now included in the switching. You can turn these automatic switches off with one variable:

```
CLAUDE_CODE_DISABLE_REFUSAL_FALLBACK=1
```